**Q: We have an everything-as-code policy. Does any part of Claude federation still need the Console?**

Yes: rules with certain scopes. Through the Claude API, a Workload Identity Federation rule's `oauth_scope` can only be `workspace:developer` or `workspace:inference`. A rule with any other scope, such as `org:admin`, is managed in the Claude Console.

In practice, a rule with `oauth_scope = "workspace:developer"` can live in Anthropic's Terraform provider as an `anthropic_federation_rule`, while the rule that lets a workload manage organization resources is created in the Console. That `org:admin` rule must target a service account whose `organization_role` is `admin`, since the default `developer` isn't enough. If an existing GitHub Actions issuer that you import backs an `org:admin` rule, make later changes to that issuer in the Console too.